A data analyst at a retailer is designing a spreadsheet that will hold group records pulled from the company's Anthropic organization. Before the first request runs, he wants to know which columns to create.

The Get RBAC Group endpoint of the Claude API, available to Claude Enterprise organizations only, returns a `BetaRBACGroup` object for the RBAC Group whose ID is given. Its example 200 response has seven fields:

```json
{
  "id": "rbac_group_012rppKaSVsmTo6NqRDXQXNF",
  "created_at": "2024-10-30T23:58:27.427722Z",
  "name": "Engineering",
  "role_ids": [
    "rbac_role_016J8xVtKpDq3Wy9ZmN2hR4s"
  ],
  "source_type": "direct",
  "type": "rbac_group",
  "updated_at": "2024-10-30T23:58:27.427722Z"
}
```

He can start with columns for `id`, `created_at`, `name`, `role_ids`, `source_type`, `type` and `updated_at`. The `role_ids` column needs some thought, because that field is an array, while the other six are strings in the example.